**Running Zoom API steps in order with earlier results available**

For a later Zoom API step to see what earlier steps returned, a backend can loop over the operations one at a time and hand each the access token and the results gathered so far:

```javascript
      const result = await op.execute(accessToken, results);
      results.push({ name: op.name, success: true, data: result });
```

No step starts until the token's scopes, read with `getTokenInfo` and split on spaces, pass `validateChainPermissions`; failed validation throws an error. The function combining these parts is `executeAuthorizedChain(operations, accessToken)`, an example for a developer's own application in the Zoom plugin's authorization-patterns reference.